**Questions and answers about reference files in Agent Skills**

In an Agent Skill, `SKILL.md` holds the main instructions, and reference files hold detail that Claude reads only as needed.

*Can one reference file send Claude on to another?*
Avoid it. When a file is reached through another referenced file, Claude might read only part of it, for instance by previewing it with `head -100`. Claude is then working from incomplete information.

*How should the links be arranged instead?*
Put all of them in `SKILL.md`, so no file is more than one hop away. Direct links help ensure that Claude reads whole files:

```markdown
**Basic usage**: [instructions in SKILL.md]
**Advanced features**: See [advanced.md](advanced.md)
**API reference**: See [reference.md](reference.md)
**Examples**: See [examples.md](examples.md)
```

The arrangement to avoid is `SKILL.md` → `advanced.md` → `details.md`, where the real content sits two links away.

*When does a reference file need a table of contents?*
Add one at the top once the file is longer than 100 lines. Even a partial preview then reveals everything the file covers, and Claude can either read it completely or go to the relevant part.

```markdown
## Contents
- Authentication and setup
- Core methods (create, read, update, delete)
- Error handling patterns
```

*Is there a way to help Claude find one specific item?*
For a Skill organized by domain, where each subject area has its own file, `SKILL.md` can carry a "Quick search" section listing grep commands that locate particular metrics:

```bash
grep -i "revenue" reference/finance.md
grep -i "pipeline" reference/sales.md
```